**Q: I was browsing Anthropic's knowledge-work-plugins repo and noticed a Zoom folder. Does it have anything for people building video calls in React?**

It does. The Zoom plugin is a partner-built Claude plugin in Anthropic's knowledge-work-plugins GitHub repository, meant for planning, building and debugging Zoom integrations. Its web Video SDK skill includes a React Hooks reference, found at `partner-built/zoom-plugin/skills/video-sdk/web/examples/react-hooks.md`.

That reference covers the package `@zoom/videosdk-react`, which it describes as the official React SDK providing custom hooks and components for integrating the Zoom Video SDK into React apps. The hooks it documents include `useSession`, `useSessionUsers` and `useVideoState`, and the components include `VideoPlayerComponent` and `VideoPlayerContainerComponent`.